# How to send a self-hosted Claude Managed Agents server's model calls to Amazon Bedrock

A self-hosted Claude Managed Agents server reads its settings from one YAML file: `compose.config.yaml` with Docker Compose, or the `server.config` value of the server Helm chart on Kubernetes. These steps point it at Amazon Bedrock.

1. **Select the provider.** `inference.provider` decides where model calls go. It defaults to `anthropic`, and the other values are `bedrock`, `vertex`, `foundry`, and `gateway`. Set it to `bedrock`.
2. **Choose the AWS Region.** Set `inference.region`, or leave it out and the server uses the Region that the AWS SDK's default chain finds.
3. **Pick the Bedrock API.** `inference.api` takes `invoke_model`, the default, or `messages`, the Claude in Amazon Bedrock (`bedrock-mantle`) endpoint.
4. **Match the AWS role to the API.** With `messages`, the server's role needs `bedrock-mantle:CreateInference` in place of `bedrock:InvokeModel` and `bedrock:InvokeModelWithResponseStream`.
5. **Check the model ID prefix.** The server puts the text in `inference.model_id_prefix` before each model ID. The default is `us.anthropic.`, or `anthropic.` with `inference.api: messages`.
6. **Keep model listing on for newer models.** With `inference.list_models` at its default of `true`, the server reads Bedrock's lists of Claude models, so agents can use a model that came out after the server's release.

```yaml
inference:
  provider: bedrock
  region: "<your-aws-region>"
  api: messages
  list_models: true
```

AWS credentials never go in this file. The server reads credentials from environment variables or from the identity that the cloud attaches to the host.

On Docker Compose, run `docker compose restart cma-server`, then confirm that `docker compose ps cma-server` shows `healthy`. The restart succeeds even if the server can't start.